The admin page of a tabletop-campaign builder needs a dropdown for how hard the model works on a plot outline, with the default preselected. The developer has sketched "light, normal, heavy" and assumes that the middle one applies to every Claude model.

The Claude API setting is `output_config.effort`, and it has five levels: `low`, `medium`, `high`, `xhigh` and `max`. Its default varies by model. Claude Opus 5 defaults to `high`, whereas Claude Opus 5.6, Claude Sonnet 5.6 and Claude Opus 5.5 default to `medium`. The dropdown should list all five values, and the Python code can send the selection explicitly so that the level doesn't shift when the model changes among these:

```python
response = client.messages.create(
    model="claude-opus-5-6",
    max_tokens=16000,
    output_config={"effort": "xhigh"},
    messages=[{"role": "user", "content": "Outline a three-session heist plot."}],
)
```